Seeing Mythos models in a platform's task budget list does not mean that every Mythos model is covered. Claude Models on Google Cloud and Microsoft Foundry (hosted on Anthropic) list Claude Mythos 5.2, Claude Mythos 5.1 and Claude Mythos 5 for this Messages API beta, which sets an advisory token allowance for an agentic loop. Claude Platform on AWS and Microsoft Foundry (hosted on Azure) list no Mythos model. Only the Claude API adds a fourth, Claude Mythos Preview.